# Pairing session: getting Claude Code to use an existing profile

*Two engineers are preparing a Linux build host that already calls the Claude API through a Workload Identity Federation profile, a named configuration file holding the federation parameters.*

**Priya:** The SDK scripts authenticate fine. What separate login does Claude Code need here?

**Tomás:** None. Claude Code and the Claude Agent SDK follow the same active-profile resolution order as the Claude SDK and the `ant` CLI, so the federation profile authenticates them without additional setup.

**Priya:** And what is that order?

**Tomás:** The `ANTHROPIC_PROFILE` variable comes first. Next is the name inside `active_config`, a one-line file in the configuration directory. With neither present, the name is `default`.

**Priya:** I never created `active_config`.

**Tomás:** The CLI probably did. `ant profile activate <name>` writes it. So does `ant auth login`, when it names a profile or when the file doesn't exist yet.

**Priya:** I looked in `~/.config/anthropic` and found nothing.

**Tomás:** That path is the default on Linux and macOS, and Windows uses `%APPDATA%\Anthropic`. This host sets `ANTHROPIC_CONFIG_DIR`, which is checked before either default. Look in the directory it names.

**Priya:** Found it, with `staging` and `production` configs. How do I run one job against staging and leave the machine's setting alone?

**Tomás:** Set the variable for that job:

```bash
export ANTHROPIC_PROFILE=staging
```

It outranks `active_config`, and no code changes. That is one reason to use profiles. The other is that federation parameters can ship inside a container image.